A team that lowered costs by running its Claude Sonnet 5 coding agent at `medium` may later want the agent to call tools more often. One control to reach for is the effort parameter of the Claude API, which balances capability against speed and cost. Substantially heavier tool usage appears at `high` or `xhigh` effort in agentic search and coding work on Claude Sonnet 5, so moving up to one of those two levels addresses the gap, at the price of higher token spend.